Token renewal inside a Kubernetes pod is handled by Kubernetes, which replaces the JWT on the mount path ahead of its expiry. With `expirationSeconds: 600`, for instance, a new token is written before those 600 seconds are up. What the developer must get right for Workload Identity Federation (WIF) with the Claude API is agreement with the federation rule, since the token has to carry the audience and lifetime that the rule expects. Both are configured on the `serviceAccountToken` projection.